**Connector URL: three parts in a fixed order**

The connector URL is the address that a claude.ai custom connector uses for an MCP server behind a Claude Enterprise MCP tunnel. It joins the route name (the name that the server has under `routes` in the `mcp-proxy` config), the tunnel domain from the tunnel's page, and the MCP server's path. The route name is the first label of the hostname. A route called `docs` with the path `/mcp` produces this URL:

```
https://docs.abc123.tunnel.anthropic.com/mcp
```